# Review comments on a draft history of MCP groups

A contributor drafted the following summary of SEP-1302 (created 2025-08-05, status Final), which formalized Working Groups (for deliverables) and Interest Groups (for discussion) in Model Context Protocol (MCP) governance:

> The SEP retired every community group that duplicated a Steering group. Registry and Inspector became Interest Groups, Governance was closed, and Auth stayed a single Working Group.

**On duplicates.** The suggested migration path handled them differently from what the draft says. The community server-identity and security groups were to merge with their Steering equivalents. The Community Working Groups marked for retirement were agent-comms, load-balancing, tool-interfaces and schema-validation.

**On Registry and Inspector.** Both were listed as Working Groups, not Interest Groups. The same went for Documentation, Server Identity and all official SDK groups. Agents was also to be a Working Group, covering Long Running / Async Tool Calls.

**On Governance.** "Closed" overstates the plan. Governance was suggested as a Working Group, with retirement as the alternative if no more work remained.

**On Auth.** The Steering Auth group was to be divided into an Interest Group and the Working Groups client-registration, improve-devx, profiles and tool-scopes. The draft should also name the other two Steering groups headed for Interest Group status: Transports, and Security, which might perhaps have had a Security Best Practices WG as well.

**On wording.** Verbs such as "retired" and "became" present the plan as completed. SEP-1302 laid out a suggested path, and each group was to be asked to confirm it after the SEP's approval. Phrases like "was to be retired" fit better, along with a note that the SEP is a historical record that does not reflect later changes.